**Q: I've ended up with a pile of findings about my Reddit campaigns and honestly no clue what to tackle first. Does the Reddit Ads Optimizer plugin for Claude have anything that sorts that out?**

It does. The skill you want is reddit-ads-action-plan, one of the nine read-only skills in the Reddit Ads Optimizer – Automations.app plugin from the Claude marketplace. It takes Reddit Ads evidence and turns it into a prioritized action plan, which gives you an order in which to work through the findings. The plan is human-reviewed: a person is meant to look it over, and the skill, being read-only, does not carry out the steps itself.